A write to a protected path, or a command requesting to run outside the sandbox, can be denied in Claude Code's auto mode before the user sees any prompt, even though a hook requested confirmation. Claude Code's own checks flag these calls as well, so the classifier gets to reject them first; an approval from it normally leads on to the prompt. Most other calls skip the classifier's decision and normally go to the permission prompt when a `PreToolUse` hook returns `permissionDecision: "ask"`.